"Map, never normalise" is the rule the Claude for Manufacturing supplier-quote-request skill applies when reading a supplier's bid into a record, and under it a lot price is not a unit price. The skill's example is a quote of "$410 for 200": that text goes in `as_quoted` and `unit_price` stays null. Dividing it would be the normalising work that the mandated bid format exists to remove. Tooling that a supplier has folded into the piece price is recorded as follows, and not as a tooling price of zero:

```
tooling_in_unit_price: true
```